An engineer asked to automate plugin management in Claude Enterprise starts by contacting one person: the primary owner of the organization, who is the one to create the credential. The owner opens https://claude.ai/admin-settings/api-access, listed as **API** under **Organization settings** in claude.ai, and makes an Enterprise Admin API key carrying `read:plugins`, `write:plugins`, or the two together. With that key, and provided the organization is on a Claude Enterprise plan, the engineer can begin calling the Plugins API.